A developer of a podcast production tool has a fast model consult a stronger one when planning episode edits. She would like to review that exchange later and asks whether the stronger model's output is kept on Anthropic's servers for retrieval.

For the advisor tool, a beta feature of Claude Platform enabled with the header `advisor-tool-2026-03-01`, the advisor model's output is returned in the API response, and nothing is stored server-side after the response. The tool is eligible for zero data retention (ZDR), with restrictions that apply to Covered Models.

The response is therefore where she gets the advice, in an `advisor_tool_result` block within `content`, and her application can save it from there. Readability depends on the advisor: `claude-opus-5-6` returns encrypted advice that only the executor model can read, whereas `claude-opus-4-8` returns advice her application can read.